Preventing prompt-injection attacks is the reason one Claude Code plugin gives for refusing to let incoming messages modify its access settings. A text that arrives asking for a new contact to be allowed cannot change the access control, because only a direct invocation in the terminal can do so. The plugin is iMessage, the macOS channel for Claude Code, and the claim that this rule prevents such attacks comes from its own marketplace listing.